**Design note: the analysis stage of a multi-document reporting system**

**Context.** A finance team produces several related documents from the same quarterly data, a job that traditionally takes multiple tools and manual coordination. The Claude Cookbook notebook "Claude Skills for financial applications" (October 15, 2025; Python, Anthropic SDK 2.0.0 or later, model `claude-sonnet-5-5`) calls chaining Claude Skills into a pipeline essential for production systems with this need. A Skill lets Claude create one kind of file. This note covers the first stage, the Excel workbook.

**Skill selection.** The stage names its Skill with a list that holds one object. `type` marks the Skill as Anthropic-provided, `skill_id` says which one it is, and `version` selects the release:

```python
[{"type": "anthropic", "skill_id": "xlsx", "version": "latest"}]
```

The value stays a list even though this stage uses only one Skill.

**Prompt layout.** The request is organized by worksheet, with each sheet named in quotes and followed by its required contents. After the data table for the first sheet, the prompt continues:

```text
Add:
- Quarter-over-quarter growth calculations
- Average and total rows
- Conditional formatting for trends
- Line chart showing revenue trend
- Column chart showing customer count
Sheet 2 - "YoY Comparison":
Compare Q4 2024 vs Q4 2023 for all metrics.
Calculate percentage changes and highlight improvements.
Professional formatting with headers and borders.
```

The first sheet, "Quarterly KPIs", therefore follows the quarters of 2024, and the second measures year-over-year (YoY) change. Each chart request states both the chart type and the metric to plot.

**Later stages.** A PowerPoint summary and a PDF report follow, each with a Skill object of the same three-key shape.